**Q: Reseller versus services partner in the Claude Partner Network: what's the difference?**

The two roles differ in what the partner does for the customer. A reseller sells Claude to its customers and holds the commercial relationship with them. Under Anthropic's reseller program, that sale runs through one contract and one invoice in the local currency. A services partner helps customers deploy Claude and build with it. The roles are not exclusive: Anthropic says many partners do both, so a single company may sell Claude to a business and also help that business put it into use. For partners, reselling adds another way to serve their customers.